**Q: Running a workshop on Claude agents next month. Has Anthropic published a compact project where the reasoning continues through a whole conversation, not only a single reply?**

Yes. Use Anthropic's example "Build an agent that thinks across tool calls". It builds a small inventory agent that demonstrates two behaviors. First, Claude reasons in the gap between one tool call and the next. Second, the agent holds on to that reasoning from one conversation turn to the following one.

Attendees extending it should know one Claude API rule: each assistant turn goes back exactly as it was received, including its `thinking` and `redacted_thinking` blocks. Also warn them that a block won't always appear. With adaptive thinking, Claude skips thinking on requests it can answer directly, and no effort level guarantees a thinking block.